**Improving the draft of a law firm review in Claude Cowork**

Before raising a billing entry with a law firm, a reviewer wants to know whether it needs checking against the invoice first. Claude Cowork marks those entries when the outside counsel review prompt includes "flag anything you're not confident about". A reviewer may also want the draft to follow the team's usual structure and tone. For that, Claude needs an example to match: an earlier partner-review memo dropped into the working folder.